Viktor, a security researcher, has written a deliberately malicious Model Context Protocol (MCP) server. He wants to list it in the central community catalog to test whether AI applications install it blindly, and he plans to label the work as a study.

The Terms of Service of the official MCP Registry (currently in preview) forbid this. Developers agree not to share malicious or harmful content, such as malware, even in good faith or for research purposes. Viktor's intentions create no exception, so the server must stay out of the Registry.

Related prohibitions apply as well. Developers may not act with intent to introduce viruses, worms, defects, Trojan horses, malware or other destructive items. They may not interfere with or disrupt the Registry or its associated servers and networks, and they may not defame, abuse, harass, stalk or threaten others.